**A call that closed before its output was ready**

An application replied to a long video render with the text "in progress, more soon" and planned to send the finished output afterward. On the Claude Messages API, that call is already over if the reply had no `status` field, because such a first result counts as final whatever its `content` says. No late result can follow. To keep the call open under async tools, the first `tool_result` needs the value `running` in its `status`, the only one of the three values that does so.